The Delete Workspace Member endpoint of the Claude API has two path parameters, and both are strings. `workspace_id` holds the ID of the Workspace, and `user_id` holds the ID of the User. Each one is written directly into the request URL:

```
DELETE /v1/organizations/workspaces/{workspace_id}/members/{user_id}
```

The workspace ID follows `workspaces/`, and the user ID follows `members/`.